Fanning a substantive task out to multiple agents is something Claude Code can do by having Claude orchestrate dynamic workflows. This behavior is separate from the effort scale that sets how many resources the model spends: it occupies no position on that scale, and it functions at any effort level the session happens to use. The setting that turns on this orchestration is called Ultracode.